**One conversation fails on every message while new ones work**

Sometimes a single conversation in Claude Desktop on third-party (3P) fails on each message sent through the LLM gateway, yet a fresh conversation works. To read the error's wording in the Code tab, select **View details** on the error card. Starting with version 18.19841.1 of Claude Desktop, that wording can finish with the advice `If other sessions work and this one keeps failing, start a new session.`